Claude Slides has a designed behavior for missing information. When a fact or figure isn't in the material you supplied, Claude is designed to ask you for it, or to leave a visible placeholder on the slide and mention that in its reply. You should still always review the deck: look at the places where Claude made an assumption, and check figures against your source material before you present.